**Checking my notes: the inspection-to-capa chain in Claude for Manufacturing claims CAPA closure time and first-pass yield as its metrics, but not nonconformance closure time. Did I get that right?**

Yes. The metrics of the `inspection-to-capa` chain in Anthropic's Claude for Manufacturing plugin are CAPA (corrective action) closure time and first-pass yield, and both are owned by the member skill `root-cause-capa`. The other member, `ncr-writeup`, also moves two measures inside the chain: nonconformance closure time and escape response time. The chain does not claim either of those. The skill's stated reason is that the chain "is named for the corrective-action loop," so it takes only the two measures that `root-cause-capa` owns.